Zero consultations across 20 SWE-bench Pro coding problems: that was the count when Claude Sonnet 5.5, running at `high` effort (its default), had Claude Opus 5.5 available for advice. Adding Anthropic's suggested system prompt for coding tasks with an advisor left the count at zero. Each problem got one attempt per configuration. The feature under test was the advisor tool, through which an executor model can consult a second model during a task.